A car wash chain's developer has to fill in an access request before automating which tools Claude can use in each site's Slack channel. The form asks what plan, what key and what permissions the work requires.

The work runs on the Claude Tag API, where named sets of access called Bundles are attached to Slack channels or workspaces. The answers for the form are:

- **Plan:** Claude Enterprise. No other organizations can use the Claude Tag API.
- **Status:** beta, with the beta header `experimental-claude-tag-2026-10-21`.
- **Key:** an Enterprise Admin API key, supplied in `ANTHROPIC_API_KEY`.
- **Scopes:** `read:claude_tag` to read and `write:claude_tag` to make changes.

Because the automation first looks Bundles up and then attaches them, the developer requests both scopes. A later report that only lists Bundles would need `read:claude_tag` alone.